**Two different 401s from the Zoom in-client OAuth example's auth middleware. What triggers each?**

The `ensureAuthorized` middleware in the Zoom plugin's in-client OAuth example (anthropics/knowledge-work-plugins) returns HTTP 401 in two cases, and the error text tells them apart. `Not authorized` means that `req.session.tokens` is missing, so the session holds no tokens. `Token refresh failed` means that tokens existed and were within 5 minutes of expiry or past it, but the helper `refreshTokens(req)` threw while renewing them.

```javascript
async function ensureAuthorized(req, res, next) {
  if (!req.session.tokens) {
    return res.status(401).json({ error: 'Not authorized' });
  }

  if (req.session.tokens.expires_at < Date.now() + 300000) {
    try {
      await refreshTokens(req);
    } catch (error) {
      return res.status(401).json({ error: 'Token refresh failed' });
    }
  }

  next();
}
```

Both branches return before `next()` is reached.